`--check-integrations` is a flag of the cold-start-interview skill in the corporate-legal plugin of Anthropic's claude-for-legal repository. When it is given, the skill instructs Claude to skip the interview itself and re-run only the "What's connected?" check from Part 0, the opening part that covers role and integrations. Claude is then to rewrite the `## Available integrations` table in `~/.claude/plugins/config/claude-for-legal/corporate-legal/CLAUDE.md`.